The support agent for a commercial HVAC contractor answers general questions well but knows nothing of the firm's own diagnostic sequence for rooftop units. Its developer wants that know-how kept somewhere reusable instead of retyped for each new agent.

In Claude Managed Agents (beta, header `managed-agents-2026-04-01`), skills fill this need. A skill is a reusable, filesystem-based resource that carries workflows, context, and best practices, and it turns a general-purpose agent into a specialist in one domain. The developer can author the diagnostic sequence as a custom skill, upload it to the workspace, and list it in the agent's `skills` array.

There is a price to plan for. Each added skill brings instructions and metadata that help the model use it, and these take a modest share of the session's context window.